At a game studio, every programmer who uses Claude Code has been handed cloud credentials to keep on a laptop. Marek, the administrator, is tired of issuing and revoking them each time a contractor joins or leaves.

Claude apps gateway removes that chore. The gateway runs as a private HTTPS endpoint on the studio's own network, and developers sign in to it through the studio's identity provider, the service that handles company logins. In the AWS example deployment, which is a working example to adapt rather than a supported production setup, each Claude Code session reaches Claude models on Amazon Bedrock through the gateway's IAM role. Because the gateway calls Bedrock with that role, no model credentials land on developer machines, and Marek's programmers only have to sign in.